**Finding and killing a batch when I didn't note its ID**

*So, slightly embarrassing: a test script started a Claude Message Batch with the wrong prompt and I closed the terminal. Can I look it up and stop it from Ruby?*

Yes, the Claude Ruby SDK has a call for each half of that. To go through your existing batches, use `list` with `auto_paging_each`:

```ruby
client.messages.batches.list.auto_paging_each do |batch|
  puts batch.id
end
```

Once you've identified the right one, pass its ID to `cancel`:

```ruby
client.messages.batches.cancel(batch.id)
```

For future runs, store `batch.id` right after `client.messages.batches.create` returns, since a batch can take up to 24 hours and `cancel` needs that ID.